**`default_jwt_svid_ttl` and Anthropic's lifetime limit**

`default_jwt_svid_ttl` is the SPIRE Server setting for the default lifetime of a JWT-SVID, the signed token that identifies a workload. For Workload Identity Federation with the Claude API, it must stay at or below the federation issuer's configured maximum token lifetime, which is 1 hour by default. The same ceiling holds for any override on a registration entry. Anthropic's token-exchange endpoint rejects identity tokens that exceed the maximum, whether SPIRE or another SPIFFE implementation issued them.

```text
default_jwt_svid_ttl = "5m"
```